`text_editor_20250728` is the version of Claude's text editor tool released on July 28, 2025. The text editor tool lets Claude view and modify text files. This update fixes some issues and introduces `max_characters`, an optional parameter that controls truncation when viewing large files. In every other respect it is identical to `text_editor_20250429`. This Python request sets the parameter:

```python
client = anthropic.Anthropic()

response = client.messages.create(
    model="claude-opus-5-6",
    max_tokens=1024,
    tools=[
        {
            "type": "text_editor_20250728",
            "name": "str_replace_based_edit_tool",
            "max_characters": 10000,
        }
    ],
    messages=[
        {
            "role": "user",
            "content": "There's a syntax error in my primes.py file. Can you help me fix it?",
        }
    ],
)
```